Anthropic's Founder's Playbook lists scaling organizational functions among the challenges of the Scale stage. A company at this stage generally needs organizational infrastructure like hiring, payroll, accounting and legal operations, regardless of how many people are running it. Whereas systematizing operations at Launch meant automating the workflows consuming founder attention, the guide says a Scale-stage startup must grow a broader array of functions, including financial reporting, compliance monitoring, contract management and customer support.